A technical writer at a small software company does much of her thinking in conversations with Claude, but every time she spots a stale paragraph in the company's help pages she has to switch to another window, find the file, and lose her place. She would like to handle the fix where she noticed the problem.

Promptless addresses this. It is a plugin listed on the Claude marketplace at claude.com/marketplace/plugins/promptless, under the tagline "Search, read, and edit your documentation". The listing says that connecting Promptless to Claude keeps documentation accurate and up to date "without leaving your conversations." To set it up, she opens the listing and uses its "Add to Claude" button, which opens in a new tab.